**Help Improve Claude on desktop or in a browser**

"Help Improve Claude", the model improvement setting that decides whether Anthropic may use a consumer account's data to improve Claude, is changed on a computer in four steps. They apply to plans such as Claude Free, Pro and Max.

1. Select your name from the settings menu and click the drop-down button.
2. Select Settings.
3. Select Privacy.
4. Under "Help Improve Claude", click the button to toggle it off or on.